Image resizing is an input-trimming lever on the Claude API that right-sizes vision inputs, meaning the images sent for Claude to look at. A companion lever handles web content: dynamic filtering, part of the web fetch tool, keeps boilerplate out of the pages that the tool fetches. Both target tokens that would be sent without influencing the answer. An agent that reads screenshots and also fetches web pages has a use for each of them.